Reviewing repositories, a security architect named Ben finds that several teams have added their own Claude Code permission rules and hooks on top of the company's policy. He wants the central policy to be the only one that counts.

Two Claude Code managed settings, among those most relevant when moving from Claude Console to Claude Enterprise, do this:

```json
{
  "allowManagedPermissionRulesOnly": true,
  "allowManagedHooksOnly": true
}
```

With `allowManagedPermissionRulesOnly` set to `true`, only permission rules from managed settings apply, and users and projects can't add their own. With `allowManagedHooksOnly` set to `true`, only managed and admin-approved hooks run.

Ben can have an Owner or Primary Owner define them as server-managed settings in the admin console, or have IT deploy them in `managed-settings.json`. The two channels don't merge, and `/status` shows which one is active.